Guidance for Claude in Slack can describe a place or a set of tools, and Claude Tag keeps the two apart. Text meant for a single channel or workspace is set through Claude Tag settings. Text such as "Check the support runbooks before you answer a customer question." can instead be stored with the tools, in a Bundle (a named set of access), as Bundle instructions. These remain distinct from whatever the channel or workspace has of its own. The Claude Tag API is in beta and limited to Claude Enterprise organizations.